Raw audio that comes with a user attached is available from just one of three raw audio callbacks in the Zoom Video SDK for Windows. That callback is `onOneWayAudioRawDataReceived`, which passes an `IZoomVideoSDKUser* pUser` beside the `AudioRawData* data_`. Mixed audio and shared audio arrive with the data pointer alone, through `onMixedAudioRawDataReceived` and `onSharedAudioRawDataReceived`. The partner-built Zoom plugin in Anthropic's knowledge-work-plugins repository lists all three in its Windows API reference as methods of the C++ callback interface `IZoomVideoSDKDelegate`.

```cpp
virtual void onOneWayAudioRawDataReceived(AudioRawData* data_,
                                         IZoomVideoSDKUser* pUser) = 0;
virtual void onMixedAudioRawDataReceived(AudioRawData* data_) = 0;
virtual void onSharedAudioRawDataReceived(AudioRawData* data_) = 0;
```